Producers at a radio station want two views of their segment-research jobs: the latest ones on the home screen, and an archive page that begins with the very first job. The developer currently fetches results and reverses them by hand.

`GET /v1/sessions` in Claude Managed Agents (beta) already sorts by creation time. Its `order` query parameter defaults to `desc`, newest first, which suits the home screen. The archive page uses `asc`, and `limit` sets the page size:

```
GET /v1/sessions?limit=10
GET /v1/sessions?order=asc&limit=10
```

Each response includes a `next_page` cursor to pass as `page` on the following request. A cursor encodes the `order` of the request that produced it, and reusing it with a different `order` returns a 400 error. The two views therefore keep separate cursors.